"No Messages Received" is a live transcription problem covered in the Zoom plugin's guide to the Zoom Video SDK for Windows. The guide names two causes: no one is speaking, or audio is not connected. Its fix is to make sure audio is connected by calling `startAudio()` through the SDK's audio helper in `onSessionJoin()`, then calling `StartTranscription()` on the example's `TranscriptionManager`.

```cpp
void onSessionJoin() override {
    sdk->getAudioHelper()->startAudio();  // Connect audio first
    transcription->StartTranscription();
}
```